**We need a fix in after the MCP hard freeze. The release manager can just sign off on that, right?**

That approval isn't theirs to give. In the Model Context Protocol (MCP) release process, any change after hard freeze has to be approved by the Core Maintainers, who provide project-wide technical leadership. The same group accepts or rejects SEPs (Specification Enhancement Proposals). The primary release manager coordinates the freezes and SEP review scheduling, and a release manager who is blocked can escalate the decision to the Core Maintainers.

Support also flows the other way. Core Maintainers make sure the release managers have the access and resources they need, and they invite them to Core Maintainer meetings.